**My understanding is that Claude's link to Rillet is read-only: it answers questions but can't change anything. Correct?**

That's mistaken, because Claude can take action in Rillet as well. Rillet is an agentic ERP (enterprise resource planning system) powered by Claude, and its Claude Marketplace listing names three actions you can perform directly through Claude: creating invoices, recording payments and amending contracts. A condition applies to all three, which is that they happen within existing permissions and controls. If you ask Claude to record a payment in Rillet, for instance, the action takes place inside the permissions and controls already in force.